`required` and `optional` are the two declarations that add fields to a subclass of `Anthropic::BaseModel` in the Claude Ruby SDK. Such a subclass defines the schema for structured outputs, the feature under which Claude's response follows a JSON schema. Each declaration takes the field name as a symbol, followed by its type.

```ruby
class FamousNumber < Anthropic::BaseModel
  required :value, Float
  optional :reason, String
end
```

In this model `value` is a required `Float` and `reason` is an optional `String`. Extra keywords such as `doc:` go on the same line, after the type.